**Q: I assumed asset-comps has to fully research every single competitor before it can finish its research. Is that how it decides it's done?**

No, the coverage targets differ by threat level. The Research phase of the asset-comps skill, in Anthropic's anthropics/life-sciences repository, stops when these conditions hold:

- The subject asset's efficacy, safety, and dosing and route are researched, or those data are confirmed not public.
- 100% of Level 1 competitors are researched with efficacy and safety data, or those data are confirmed not public.
- At least 90% of Level 2 competitors are researched.
- Level 3–4 (early-stage) competitors are at least identified with a mechanism.

The phase also ends when the budget set in the skill's SKILL.md is reached, with any shortfalls recorded as gaps.